Before a trial product is stored or prepared, it has to reach the site, so a protocol records whether it comes from the sponsor, a commercial source or pharmacy procurement, whether shipping is temperature controlled or needs special handling, and how the pharmacy verifies receipt. Acquisition is the first of six topics, followed by storage, preparation, handling precautions, dispensing and accountability, and expiration and stability. Together they make up the 100-line-target Section 6.3, "Preparation/Handling/Storage/Accountability", in Anthropic's clinical-trial-protocol skill (anthropics/healthcare repository).